**Recognizing a user profile object**

A Claude API response marked `"type": "user_profile"` describes one of a platform's end customers. Besides the type, it holds `id` and `name`, the timestamps `created_at` and `updated_at`, the pair `enforcement_status` and `enforcement_actions`, and `access_type`, `external_user_details`, `metadata` and `programs`. Beta headers change the list: `user-profiles-2026-09-04` and earlier replace `programs` with `trust_grants`, and the legacy `user-profiles-2026-03-24` and `user-profiles-2026-08-18` headers omit `external_user_details`. With no such header, this object is the 200 response of `POST /v1/user_profiles`, Create User Profile.